Only the extremes of a customer ranking are used to learn who a business's best customers are: the highest 25% by value and the lowest 25%. Everyone between those two quartiles is left out of the comparison, on the view that the middle reveals nothing. This split is the third step of the Ideal Customer Profile method that the lead-finder skill in Anthropic's Small Business plugin follows.